**Routing envelopes in approver order**

A contracts team that wants to see where a signature stands, or to have an envelope go to approvers in order, needs the DocuSign connection in place. Both functions, tracking signature status and routing envelopes in approver order, belong to the Commercial Counsel plugin in Anthropic's claude-for-legal GitHub repository and apply once DocuSign is connected. The plugin lives in the `commercial-legal` directory and ships with DocuSign already listed among its connectors.